**What do PHP and Ruby apps install to reach Claude on Bedrock?**

*Slightly odd stack on our side: one PHP app and one Ruby app, and both need Claude through Amazon Bedrock's `bedrock-runtime` endpoint. What goes in each?*

Each app takes the Anthropic SDK plus an AWS library. For PHP, require the Anthropic SDK below 1.0 together with `aws/aws-sdk-php`:

```bash
composer require "anthropic-ai/sdk:<1.0" aws/aws-sdk-php
```

In Ruby, add two gems to the Gemfile:

```ruby
gem "anthropic", "~> 1.0"
gem "aws-sdk-bedrockruntime"
```

The constraints differ by language, `<1.0` for PHP and `~> 1.0` for Ruby, but they do the same job. Both select the last major version before API version `2026-10-21`, which Claude models numbered 4.6 or lower don't support on Bedrock.